**I'd like to log every desktop action in one place instead of editing each tool method. Is there some middleware hook in the computer toolset?**

Yes: override `execute(ctx, name, input)` in your `BetaAbstractComputerToolset20260801` subclass. In the Anthropic TypeScript SDK's beta computer toolset (`computer_toolset_20260801`), putting your own code before and after a call to `super.execute(...)` runs it around every call. You can also skip `super` entirely and forward every call to a remote desktop.

Two cautions apply. First, `execute` runs after `confirm`, the approval callback, so nothing checks an input that you change inside `execute`; the approver will have seen the earlier version. Second, overriding `execute` marks every tool as served, which means the model is offered all of them. Turn off any you don't serve with the `configs` option, such as `configs: { zoom: { enabled: false } }`.